Different needs in Cowork map to different components. To teach Claude a workflow through reusable instructions, use a skill. For access to an external service, the component is a connector, which is an MCP server. When Claude should hand work to a specialized subagent, that is an agent. A script that must run at a defined point in a session is a hook. Any mix of these can be packaged together in one Cowork plugin.